**We route traffic between Opus, Sonnet and Haiku. Which model IDs in those families accept message threads?**

Thirteen Opus, Sonnet and Haiku models support message threads, the Claude Messages API beta enabled by the `message-threads-2026-08-12` header.

- **Opus:** `claude-opus-5-6`, `claude-opus-5-5`, `claude-opus-5`, `claude-opus-4-8`, `claude-opus-4-7`, `claude-opus-4-6` and `claude-opus-4-5-20251101`.
- **Sonnet:** `claude-sonnet-5-6`, `claude-sonnet-5-5`, `claude-sonnet-5` and `claude-sonnet-4-6`.
- **Haiku:** `claude-haiku-5-5` and `claude-haiku-4-5-20251001`.

Two of these IDs carry a date suffix, `claude-opus-4-5-20251101` and `claude-haiku-4-5-20251001`, so copy them exactly into your routing table. Several Fable and Mythos models support the feature as well.